The full-detail passage for Claude Opus 5.6 goes in the system prompt when written work, such as a legal review, leaves out detail the reader needs. Its exact wording is:

```text
Do not set yourself a word, page or item target. Keep each point tight, but never shorten the work by leaving points out: the reader uses it as the full record and will not re-read the sources, so anything omitted is lost to them. Keep any summary short and let the body run as long as the material needs.
```

Because it makes responses longer and costlier, it should not be added by default.